**Committing, branching and resolving conflicts in plain English**

Checking which files changed, writing a descriptive commit, creating a branch, viewing recent history and sorting out merge conflicts can all be requested in ordinary sentences. A developer might type "show me the last 5 commits", then "create a new branch called feature/quickstart", and later "help me resolve merge conflicts". Prompts like "what files have I changed?" and "commit my changes with a descriptive message" work the same way. Claude Code in the terminal supports this conversational style of using Git.